**We run stream processors on Atlas. How much of that work does the MongoDB Atlas (Managed MCP) plugin for Claude cover?**

The plugin has a dedicated skill for it, `mongodb-atlas-stream-processing`, which manages MongoDB Atlas Stream Processing (ASP) workflows. Its description in the MongoDB Atlas (Managed MCP) listing names five areas that it handles:

- workspace provisioning
- data source and sink connections
- processor lifecycle operations
- debugging diagnostics
- tier sizing

That means setup tasks such as provisioning a workspace and connecting data sources and sinks are in scope, along with later tasks such as diagnosing a problem or sizing a tier. The plugin works with Atlas clusters only and connects through the Atlas Managed MCP Server.